**Help desk log: four search tickets from a Claude Enterprise organization with CMEK**

This organization added its customer-managed encryption key (CMEK), its own key for encrypting covered Claude Enterprise data, on October 14, 2026.

**Ticket 1: "My November project notes aren't in search results."**
The notes were added on November 18, 2026, and haven't changed since. Because the key was added before December 10, 2026, content added between key setup and that date might be missing from search until it's next updated. The member was told that the notes fall in this window.

**Ticket 2: "I can't find a figure from my weekly scheduled task's output."**
The task runs in the cloud. Under CMEK, Cowork sessions in the cloud aren't indexed, and cloud runs of scheduled tasks are included in that. Only titles match a search. The member was advised to search by title, then open the run to read the figure.

**Ticket 3: "You asked iPhone users to update Claude. Why?"**
In Claude for iOS earlier than 1.260916, chat search sends the typed terms in the request URL, the address the app calls. Terms sent that way might be recorded in logs outside the organization's key. The member updated to 1.260916, which keeps chat search terms out of the URL.

**Ticket 4: "My Android app shows 1.260916. Is that new enough?"**
It isn't, because that number is the iOS threshold. Claude for Android sends chat search terms in the request URL in versions earlier than 1.261123, where they might be logged outside the key. The member needs 1.261123 or later.